**One run of the On-Call Kit `handoff` skill, in sequence**

The file `skills/handoff/SKILL.md` in Anthropic's anthropics/oncall-kit repository instructs Claude on producing the weekly on-call handoff. A run can be followed in stages.

**Trigger.** The weekly routine fires, or someone asks for a handoff, a shift summary, or to "catch the next on-call up".

**Collection.** Claude is to fan out across every capability in `STACK.md`, the file mapping capabilities to the channel's connected tools, for a window that defaults to the week since the last handoff. From `pager` come all pages and incidents with their state, severity and resolution. From `alert-channels` come what fired, what people said and what never got a thread. `code` supplies reverts, deploys and merges/PRs touching on-call-relevant paths, and `metrics` supplies the week-over-week trend of the health signals in `ONCALL.md`. The shift's new `lessons.md` entries and each incident record's history complete the set.

**Measuring intake.** The alert/thread timeline gives the time a symptom began, and the incident record gives the time an incident was declared. The "Intake health" line reports the median and the worst gap for the week. Should incidents routinely run 40 minutes before a declaration, the skill makes that the process finding of the week: "you can't fix an intake path you don't measure."

**Checking for drift.** This required weekly section flags `STACK.md` bindings that failed or returned a 403, reference files whose first-checks cite an unresponsive tool or query, and hints in the `deploys` feed or announcement channels of a completed migration, replaced tool or renamed service. It also tests the "Standing work" canvas, the routine registry, against the channel's actual routines; the registry gets fixed and unregistered routines get flagged.

**Posting.** At the shift boundary, the triage-ready handoff goes to the channel with everything the incoming on-call needs.